**Can I delete the `anthropic-version` header from my Rust Bedrock builder?**

*It looks like leftover boilerplate. Surely the SDK chooses the version.*

Keep it if you call a Claude model numbered 4.6 or lower, because the header is required for those models. They don't support the latest SDK default, API version `2026-10-21`, on Amazon Bedrock, and sending it can produce a 400 error.

```rust
use anthropic::{
    platforms::bedrock,
    types::messages::{MessageCreateParams, MessageParam},
};

#[tokio::main]
async fn main() -> anthropic::Result<()> {
    let client = bedrock::ClientBuilder::from_env()
        .region("us-west-2")
        .default_header("anthropic-version", "bedrock-2023-05-31")
        .build()?;

    let params = MessageCreateParams::builder()
        .model("global.anthropic.claude-opus-4-6-v1")
        .max_tokens(256)
        .messages([MessageParam::user("Hello, world")])
        .build();
    let message = client.messages().create(params).await?;
    Ok(())
}
```

This example calls the global endpoint on `bedrock-runtime`. The requirement is the same for `us.anthropic.claude-opus-4-6-v1`, the US regional ID for Claude Opus 4.6.